**Q: If I miss a question during product-legal setup, does it quietly leave a blank in my profile and move on?**

A: No, the instructions forbid that. Before writing the practice profile, which is the configuration the plugin reads, the cold-start-interview skill in Anthropic's claude-for-legal product-legal plugin tells Claude to review the interview and list every question that was skipped or answered with a placeholder. Claude then asks whether you want to fill any of them now or leave them as placeholders, and waits for your answer before writing.

The profile is never to be written with silent gaps. Each placeholder should be your deliberate choice to skip, "not a question that scrolled past unanswered."